**What a blocked Claude Mobile user experiences**

Users get no warning from Claude before a Team or Enterprise organization turns on Mobile app restriction, which is why admins should announce it first. Being blocked doesn't sign anyone out, and personal accounts and other organizations remain usable. On opening the restricted organization in a blocked Claude Mobile app, the user finds the chat replaced by "Not available in this app," although the wording in Claude Duet may differ.